**Dispatch by `/<name>` in the Claude Agent SDK**

`/<name>` at the start of the prompt string runs a command in the Claude Agent SDK. This dispatch is independent of the `skills` option, the setting that controls which skills Claude can invoke, so a user-invocable skill runs by name even if that list omits it. Commands that act on conversation history, `/compact` among them, need prior messages to work with. This TypeScript call runs a `security-check` skill that the list leaves out:

```typescript
import { query } from "@anthropic-ai/claude-agent-sdk";

for await (const message of query({
  prompt: "/security-check",
  options: { skills: ["pdf", "docx"] }
})) {
  console.log(message);
}
```